**My alerting lists deployment runs with `has_error=True`. Will that catch the case where the scheduled agent itself gets removed?**

No. In Claude Managed Agents scheduled deployments (beta, header `managed-agents-2026-04-01`), archiving or deleting the deployment's agent writes no deployment run record, and no further sessions are created. A Python check like this one finds nothing for that event:

```python
for run in client.beta.deployment_runs.list(deployment_id=deployment.id, has_error=True):
    print(run.created_at, run.error.type, run.error.message)
```

The deployment is archived instead: in the same operation if the agent was archived, or at the next scheduled trigger if it was deleted. Lifecycle changes, including archival, are delivered as `deployment.*` webhook events, so watch those too. An archived subagent is a different case, since that does record a failed run with `agent_archived_error`.